The on-call channel at a logistics company keeps filling with red alerts that read "loaded 4,200 routes" and "cache warm". Hana, who maintains the internal assistant app, traced them to her own code: it flags anything a launched helper process prints on its error stream as a failure.

Her app is a Model Context Protocol (MCP) client that launches servers over the stdio transport, and her assumption does not hold there. Specification version 2026-07-28 says a server MAY write UTF-8 strings to `stderr` for any logging purpose, which covers informational and debug messages as well as errors. A client SHOULD NOT treat `stderr` output as a sign that something went wrong.

Hana has three permitted options for that stream: capture it, forward it, or ignore it. Capturing it into an ordinary log file keeps the text available without raising alerts.